Discounts don't slow an organization's progress toward a spend limit that it configured on Claude Models on Google Cloud (Anthropic managed), because the tally uses list prices. The tally can also run a few hours behind real traffic, so a $2,000 limit may be passed while requests still succeed, and the customer owes for that usage. When the counted spend does reach the limit, the response that requests get is the spend limit error.